**Help desk replies: three tickets about Claude in Microsoft Foundry**

**Ticket 1: "My script says `Invalid API key`, and my teammate's says `403 Forbidden`. Is it the same problem?"**

They call for different checks. `Invalid API key` and `401 Unauthorized` concern the credential, so verify the API key, or the Microsoft Entra ID access token if that is how the script authenticates. To see the right key, open the Foundry portal, choose **Build** > **Models**, and look at the deployment's **Details** tab. Your teammate's 403 indicates that the Azure account might be missing permissions. Make sure an appropriate Azure role-based access control (RBAC) role is assigned, for example **Cognitive Services User** or **Foundry User**.

**Ticket 2: "I picked a model ID from the list of available models and got `Deployment not found`."**

A listed model still has to be deployed before you can call it, so confirm that first. Next, check that `model` (`Model` in C# and Go) holds the name of your deployment. Last, check that your Azure region offers the model or deployment. The same three checks cover the message `Model not found`.

**Ticket 3: "Our import job loops over records and starts receiving `429 Too Many Requests`."**

The job has exceeded its rate limit. Add retry logic with exponential backoff, meaning that the wait grows after each rejected attempt. Separately, consider asking for a higher rate limit, which you can request through Azure support or the Azure portal.